**Confirming availability before planning a catalog cleanup**

An engineer at a used-car marketplace wants an agent to split a cleanup of thousands of listings among many other agents. His company reaches Claude through AWS, while a sister team uses Google Cloud. Before writing a plan, he needs to know whether both teams can build it and how mature the feature is.

The fit is workflow runs in Claude Managed Agents. A workflow is a program that an agent writes to run many agents and combine their results, and a run is one execution of it. Workflow runs are in beta, and the beta header is `managed-agents-2026-04-01`. Three platforms offer them, each in beta: the Claude API, Claude Platform on AWS, and Claude Models on Google Cloud (Anthropic managed). Both teams can build on one of those, and his plan should record the beta status.